**Thinking block compatibility between Claude Mythos 5 and Claude Mythos 5.2**

Claude Mythos 5.2 reads the thinking blocks, the model's stored reasoning, that Claude Mythos 5 produced. A conversation moved from `claude-mythos-5` onto `claude-mythos-5-2` therefore keeps its earlier reasoning. The reverse does not hold: Claude Mythos 5 can't read blocks from Claude Mythos 5.2. In that direction the API drops the blocks, and the request still succeeds.